**Schema decisions for an internal catalog of Claude models**

Our catalog began with global constants. Entering Claude Haiku 4.5 showed which of them must become per-model fields.

**Model ID is keyed by offering.** A single "Google" column is too coarse. Claude Models on Google Cloud (Google managed) calls the model `claude-haiku-4-5@20251001`. The Anthropic managed offering calls it `claude-haiku-4-5-20251001`, matching the Claude API.

**Prompt caching takes three price fields.** For Claude Haiku 4.5 the entries per million tokens are $1.25 for a 5-minute write, $2 for a 1-hour write and $0.10 for a read.

**The read ratio is stored with each model.** That $0.10 is a tenth of the $1 base input price, but a constant of 10% would overstate others. The rate is 2.5% for Claude Fable 5.2 and 5.1 and Claude Mythos 5.2 and 5.1, and 5% for Claude Opus 5.6 and 5.5 and Claude Sonnet 5.6 and 5.5.

**Cutoffs take two fields.** The reliable knowledge cutoff marks where knowledge is most extensive and reliable: Feb 2025 for Claude Haiku 4.5. Its training data cutoff is Jul 2025. Reliable cutoffs elsewhere are Jun 2026 (Claude Haiku 5.5, Claude Fable 5.2) and Oct 2026 (Claude Opus 5.6, Claude Sonnet 5.6).

**Word estimates depend on a tokenizer field.** A million tokens is about 750k words on models before Claude Opus 4.7. The tokenizer introduced with Claude Opus 4.7 gives roughly 555k words or 2.5M Unicode characters. The 200K window of Claude Haiku 4.5 displays as roughly 150k words.

**Modalities are split by direction.** Claude Haiku 4.5 accepts text and images and returns text.